As a software tester, Lena wants proof that generated code works before she moves on. Anthropic's "Ship Your First Managed Agent" workshop, which teaches Claude Managed Agents in four parts, provides it with one command, where N is the part number:

```
python check.py --part N
```

The script drives the live API and prints PASS or FAIL per part. The README says each check takes one to three minutes, because it runs the real agent.

Lena does not have to request it. The workshop's `AGENTS.md` says the learner will not ask, so the coding agent must always run the check itself, fix what fails and run it again until it passes. It then explains its work in three short bullets: what changed, which Managed Agents concept it uses, and where to see it in the dashboard.